**Q: Pool's empty. How do I add seats in Claude for government? Also need a tier we don't have yet.**

Contact Anthropic for both. In Claude for government, increasing the number of seats in a billing account's pool and adding a new seat tier to that pool are requests that go through Anthropic. The **Seats** page in the tenant admin portal lets a tenant administrator divide the pool that already exists, and it rejects a save that would give the account's organizations more seats on a tier than the pool has. If another organization on the same billing account has unused seats, you can lower its allocation, save, and then raise the one that needs them.